**Briefing: the Infobip Documentation plugin for Claude**

*What it is.* Infobip Documentation is a plugin listed on the Claude marketplace, at claude.com/marketplace/plugins/infobip-documentation. The listing sums up its purpose in one line: "Search and browse Infobip docs from Claude." The subject of the plugin is Infobip's written reference material, which a user can reach while working in Claude.

*What a user can do with it.* Three actions are named in the listing: finding, browsing and referencing Infobip's material directly from Claude.

*What material it reaches.* Four kinds of Infobip content are covered:

- product documentation
- API guides
- setup instructions
- release notes

*What it is for.* In the listing's words, the plugin is "Useful for answering product, technical, and implementation questions fast." The listing also carries the line "Build flexible workflows with industry-leading communication APIs." Both statements are the listing's own descriptions.

*Tools.* The Tools heading of the Infobip Documentation listing has a single entry:

```
explore
```

No other tool is listed for the plugin.

*Where to add it.* The marketplace page for Infobip Documentation has an "Add to Claude" link, which opens in a new tab.